The Agent Platform login wizard in Claude Code collects the Google Cloud project and region, checks which Claude models that project is able to invoke, and offers to pin those models. It then stores the outcome in the `env` block of the user settings file. Because the values are saved there, a person signing in through Google Cloud's Agent Platform (formerly Vertex AI) does not have to export environment variables by hand.